A developer-productivity lead has been asked to bring automated code review to several hundred engineers. He wonders how a much larger company started and how far it got.

The Uber episode of Office Hours with Boris Cherny, a series on claude.com, gives one account. According to the episode, Uber ships 65,000 diffs (sets of code changes) a week, and an AI reviewer sees 90% of them. Uber's Chief Technology Officer, Praveen Neppalli Naga, tells Boris Cherny how the company got there in three steps. Uber started with a few small experiments. It had its best engineers coach others. It also matched each task to the right Claude model. The lead can compare his own rollout plan against those three steps.